**Q: Anything that could stop the Zoom Video SDK script-tag setup from working on some users' machines?**

Blocking of source.zoom.us is the risk that the Zoom plugin's CDN example flags. In the session join pattern of that partner-built plugin, found in the anthropics/knowledge-work-plugins repository, an HTML comment warns that some environments and ad blockers may block source.zoom.us. Its advice is to allowlist the domain or to use a permitted fallback strategy. The example page itself loads the SDK from the path `js/zoom-video-sdk.min.js`:

```html
<!-- Some environments/ad blockers may block source.zoom.us. Allowlist or use a permitted fallback strategy. -->
<script src="js/zoom-video-sdk.min.js"></script>
```

The warning says "may block", so it applies to some setups rather than all of them.